**Q: Am I right that even my above-level students get the glossary and sentence frames on the ELA worksheets from `k12-lesson-differentiation`?**

You are. All three ELA student materials (`worksheet_group_a`, `worksheet_group_b` and `worksheet_group_c`) include a vocabulary glossary, sentence frames, the "If you finish early" anchor task and an open-ended reflective prompt. The `k12-lesson-differentiation` skill ties this to rubric item O5, Universal Design for Learning (UDL) across all tiers.

These elements are all pulled from `shared`, the content common to every tier, so they are identical across tiers by construction. The worksheets are for students only and contain no teacher notes, look-fors or rationale.